The `before_id` query parameter makes a Compliance API Activity Feed call an incremental read. Its value is the `first_id` that a previous response returned. In cURL, `-G` sends the URL-encoded values as a query string, and the Compliance Access Key travels in the `x-api-key` header:

```bash
curl --fail-with-body -sS -G \
  "https://api.anthropic.com/v1/compliance/activities" \
  -H "x-api-key: $ANTHROPIC_COMPLIANCE_ACCESS_KEY" \
  -H "anthropic-version: 2026-10-21" \
  --data-urlencode "limit=5000" \
  --data-urlencode "before_id=activity_01DeFgHjKmNpQrStUvWxYzAb"
```

The key needs the `read:compliance_activities` scope, and `limit=5000` asks for the largest page that the feed allows.